Work that has to happen the moment a Claude Code session launches can't rely on an MCP tool hook, since such hooks are skipped at that point. They run only on a later firing of the event, after `/clear` or a compaction. For launch-time needs, the handler to choose is one that executes a shell command: a `type: "command"` hook registered on `SessionStart`, in place of `mcp_tool`.